**`usage` in the Messages API**

`usage` reports the token counts by which Anthropic's API bills and rate-limits. A request's total input is `input_tokens` plus `cache_creation_input_tokens` plus `cache_read_input_tokens`. These counts do not correspond one-to-one with the visible request or response, because the API transforms a request into a format suited to the model and parses the model's output before returning it. As one example, `output_tokens` is non-zero even when Claude's response is an empty string.

```python
total_input = (
    (usage["input_tokens"] or 0)
    + (usage["cache_creation_input_tokens"] or 0)
    + (usage["cache_read_input_tokens"] or 0)
)
```